**The three session retention settings in Claude Desktop on third-party (3P)**

Claude Desktop on third-party (3P) has three settings that control session retention, the automatic and permanent deletion of idle sessions from people's devices:

```
chatSessionRetentionDays
coworkSessionRetentionDays
codeSessionRetentionDays
```

Each one applies to a single kind of session: chat, Cowork or Code, in that order. An admin starts retention by setting one of them to a number of days. If a setting is left unset, sessions of that kind are kept. Anthropic's changelog entry of Sep 10, 2026 named these settings.